`events:` is the keyword through which `client.beta.sessions.events.send_` delivers user input to a Claude Managed Agents session in the Ruby SDK's beta namespace. It is an array, even for a single message. A user's message is an event of type `user.message`, and its `content` is itself an array of blocks, such as a `text` block. The method name ends in an underscore, `send_`, to avoid shadowing `Kernel#send`. The session ID is the first argument.

```ruby
client.beta.sessions.events.send_(
  session.id,
  events: [{
    type: "user.message",
    content: [{type: "text", text: "Review the auth module"}]
  }]
)
```